**Q: Our firewall logs show Claude Desktop on 3P hitting `downloads.claude.ai` every few minutes, even on machines set up with the offline installer. What is that, and will blocking it break the app?**

That pattern matches the model catalog, a signed list that labels the model picker. Claude Desktop on third-party (3P) fetches it from `downloads.claude.ai` at launch and then every 5 to 15 minutes, and devices installed with the offline installer make the request too.

The app doesn't need the catalog to run, and a blocked catalog request affects nothing else. While the catalog is unreachable, sessions still start, and the model picker keeps the model names and effort options that the app last fetched or shipped with.